**Questions users ask about custom hillclimb results pages**

These answers concern the Claude API eval workflow. There, a hillclimb tries successive variants of an app against a set of eval cases, and a custom HTML results page can be built alongside `report.html`.

*Can I see which individual cases got better or worse?*
Yes. Below the table of variants comes a second table with one row for each case. Every variant's score for that case sits side by side in the row, and rises and falls are marked.

*My eval set mixes several kinds of input. Can the table reflect that?*
The case table is either sortable or grouped by `tags[0]`, the first tag on each case. A grouped table shows a mean for each group. If the first tag is a topic such as billing or shipping, each topic gets its own mean.

*Why is there no chart?*
A chart is optional, and a page with only the tables is complete. One that is drawn plots only what was tried in each round, in the order of the rounds.

*Where is the view that compares two transcripts next to each other?*
It is not part of the default page. A side-by-side transcript view is an extra, built when the user asks for it. Even then, test-split transcripts are never embedded.

*Some attempts crashed. Did they drag the average down?*
No. Errored and truncated attempts never enter a mean. Means are taken per case over the reps (repeated attempts) whose status is ok, then over cases, which keeps the page in agreement with `report.html`. The failed attempts are counted and the count is printed beside the mean, so a reader sees both the score and how many attempts did not complete.